**Dead mouse wheel and corrupted terminal in iTerm2 with tmux**

An unresponsive wheel, together with a terminal left in a broken state after a double-click, can come from running Claude Code's research-preview fullscreen rendering where iTerm2 shows tmux panes as its own native splits. In that setup neither mouse tracking nor the alternate screen buffer behaves properly. The setup is iTerm2's tmux integration mode, entered with `tmux -CC`, and fullscreen should stay off there. Launching ordinary tmux in iTerm2, leaving out the `-CC` flag, avoids the incompatibility.